A company builds an AI product for its customers and also uses AI systems in its own operations. Its AI governance counsel finds that one long list of duties keeps blurring which ones come from building and which from using.

The aia-generation skill in the AI Governance plugin of Anthropic's claude-for-legal repository separates them. When `AI role` under `## Company profile` is `Both` (provider/builder and deployer), Section 6 of the AI impact assessment must include a table for each regime:

| Obligation | As provider | As deployer |
|---|---|---|
| [specific obligation, pinpoint cite] | [what applies / does not apply / with what carve-outs] | [what applies / does not apply / with what carve-outs] |

The skill's reason is that most regimes impose materially different obligations on providers and deployers, and a single undifferentiated list misses obligations and conflates risks.